`switchModelsOnFlag` is the Claude Code setting that determines what happens when a safety classifier flags a request: Claude Code either switches models automatically or pauses. `subagentPromptCacheTtl`, another key in the model and responses group, chooses the prompt cache lifetime for subagents and for other requests outside the main conversation. Both have the scope Any file, which covers user, project, local and managed settings.